Kofi runs virtual dance classes on a site built with the Zoom Video SDK for Web. He asks his developer for three things: a flipped picture like a studio mirror, a way to put one dancer front and centre, and a still image of a pose.

All three are methods on the Stream object, which the client returns from `getMediaStream()` after joining. `mirrorVideo(enable)` mirrors the video. `spotlightVideo(userId)` spotlights the given user. Each of these returns `ExecutedResult`. For the still image, `screenshotVideo(userId?)` takes a screenshot of video and returns `Promise<Blob>`; its user ID argument is optional.

```typescript
await stream.mirrorVideo(true);
await stream.spotlightVideo(userId);
const image = await stream.screenshotVideo(userId);
```